A youth sports coach is putting together a resource sheet for adult volunteers. Several of them rarely make phone calls, so he wants to list the ways a survivor of sexual violence can reach a national hotline by typing in an app.

RAINN, the Rape, Abuse & Incest National Network, has expanded from its traditional phone, online and text hotline to encrypted messaging platforms. In a Q&A with Anthropic, CTO William Bondurant said RAINN has been adding ways for survivors to reach it through Signal and WhatsApp, and he described Telegram as coming soon. The coach can list Signal and WhatsApp beside phone, online and text, but Telegram was still ahead at the time of that interview. Bondurant tied the expansion to RAINN's obligation to be completely anonymous and confidential: "You don't have to give us any information about who you are. When you're ready, we're here."